A redline written in Word can become a client update with nothing rebuilt, because Claude's context carries across the Microsoft 365 suite. Anthropic's legal industry guide credits this to Claude for Microsoft 365 and recommends the product for drafting, redlining and comparing documents in place. Its sample task, which refers to an MSA (master services agreement), is "Redline this MSA against our playbook and produce a deviation summary."